**Q: We're about to overhaul our own product around agents, and leadership wants several review layers involved. Did monday.com say anything about team structure during its rebuild?**

It did. One of the five lessons monday.com's team shared in Anthropic's August 20, 2026 article is that small teams move faster when everything is changing at the same time. During monday.com's agent-first rebuild, direction, UX, technology, pricing, the trust model, and the company's own definition of good were all in motion simultaneously. In the team's view, layers of stakeholders would lose that much detail. Small teams that had clear ownership and fast decision rights stayed close to it.